**Why 5 minutes and 1 hour are minimums, not deletion times**

Cached data on the Claude API does not vanish at the exact moment its lifetime ends. The 5-minute standard lifetime and the 1-hour extended lifetime are minimums, and removal follows promptly rather than immediately. Until then, nothing from the cache is stored at rest, because it exists only in memory. What prompt caching holds there is the KV (key-value) cache representations of the content together with cryptographic hashes of it.